# One Event, Four Edits: Tracing the Reduction to a Leaf Entry

Rebuilding a leaf for Anthropic's Access Transparency transparency log (beta) can be followed as a short series of edits to the event that the Activity Feed returns. Here is part of an `anthropic_access` event:

```json
{
  "workspace_id": "wrkspc_01PaGUP2rbg1XDh7Z9W1CEpd",
  "workspace_uuid": "b6ce2143-1083-d4a7-247c-17530f55a076",
  "actor": { "type": "anthropic_actor", "email_address": null },
  "resource_details": { "type": "message", "id": "msg_01HXAMPLE12345678" },
  "transparency_log_leaf_index": 17
}
```

**Edit 1: discard outsiders.** A leaf version is a fixed set of fields. `workspace_uuid` and `transparency_log_leaf_index` are outside it and disappear; `workspace_id` stays.

**Edit 2: complete the nested objects.** `actor` ends up with exactly `type` and `email_address`. `resource_details` ends up with exactly `type`, `id`, and `parent`. The event sent no `parent`, yet the result is `{"id":"msg_01HXAMPLE12345678","parent":null,"type":"message"}`, because `parent` is always `null`, as is `email_address`.

**Edit 3: collapse absent objects.** This event needs no change here, but many access events come without `resource_details`. If it or `actor` is missing or `null`, write one `null` for the entire value instead of an object filled with nulls.

**Edit 4: canonicalize and prefix.** Serialize the version's full field set as RFC 8785 (JSON Canonicalization Scheme) JSON, with sorted keys, no insignificant whitespace, and minimal escaping, then place the schema-version byte before the UTF-8 bytes. In Python, where `leaf` is the edited dictionary:

```python
import json

body = json.dumps(leaf, sort_keys=True, separators=(",", ":"),
                  ensure_ascii=False).encode("utf-8")
entry = bytes([0x02]) + body
```

No numbers exist anywhere in a leaf. A numeric value in `body`, such as the `17` above, shows that an edit was missed.